**Three eval runs around a folded skill, compared**

When Anthropic's single-agent-loop-kit folds a subagent into the main agent, the subagent's knowledge becomes a skill and its API calls become tools. Three different runs bear on that skill afterwards.

| Run | What it covers | How it is arranged |
| --- | --- | --- |
| Skill-removal check | Tasks that touch the skill's domain, with the skill removed and the tools left in | Its own variant with the same reps; a paid run, included when the fold's size is first stated |
| Whole eval without the skill | Every task | A further paid run that no earlier approval covers; put to the person at the check-in with its estimate |
| The subagent's own eval, if it had one | Now pointed at the main agent | Kept next to the skill; the owning team keeps running it |

The first run asks whether the skill does anything. A matching score with and without it shows that the model does not need the skill, and the kit then recommends deleting the skill while keeping the tools. No code has to change for this check, because a switch hides the skill. `templates/skill_loader.py` includes such a switch.

The second run exists because the first has a limited reach. Taking a skill out alters the prompt seen by every task. The system that would be kept is the one without the skill, and only that domain's tasks have been run under that condition.

The third is ongoing work instead of a one-time check. The eval that once belonged to the subagent becomes the skill's eval.